Step 5b of Anthropic's `k12-lesson-plan-creation` skill, the step in which every document is made, picks a rendering path. Claude checks whether its artifact tool can create an artifact from a published type and, if it can, looks at the tool's type list. Claude then takes the first case that applies. When Design is in the type list, it reads `rendering/claude-artifact.md`. When Design isn't listed, or there is no such tool, it reads `rendering/docx.md`.